**Q: There's a saved portfolio in my analytics platform under another name that holds the same funds as this household. Would the Claude rebalance review just use it?**

Not without asking you. The risk and stress analytics in Step 2b of the portfolio-rebalance-review skill (from Anthropic's Claude for Financial Advisors plugin) read a saved portfolio, so Claude begins by listing your saved households and saved portfolios. Both lists show saved objects only, which means accounts synced from the custodian never appear in them. A saved portfolio whose name isn't this household's is at most a candidate, whatever it holds. The skill's reason is that another client on the same model can hold the same funds.